**Decision guide: should a Client View app send a Zoom tracking ID?**

This guide follows the Meeting SDK Web tracking ID reference in the Zoom plugin, a partner-built Claude plugin in Anthropic's knowledge-work-plugins GitHub repository. A tracking ID is a string that an application passes when a user joins a Zoom meeting.

*Does the goal match a listed use?* The reference names four use cases. An application may need to connect meeting participants to its own user database. It may need to identify the same user across meetings, to track conversions, or to support analytics and reporting. A project with one of these goals fits what the reference describes.

*Where does the value go?* In Client View, the application passes `trackingId` to `ZoomMtg.join`. The other fields are the ones that the Component View example also uses: `sdkKey`, `signature`, `meetingNumber` and `userName`.

```javascript
ZoomMtg.join({
  sdkKey: SDK_KEY,
  signature: signature,
  meetingNumber: meetingNumber,
  userName: 'User Name',
  trackingId: 'your-tracking-id-here'
});
```

*Does the planned ID follow the recommended practices?* The reference gives three, and each can be turned into a check:

1. The ID stays consistent from one session to the next.
2. The ID contains no sensitive data.
3. The schema for the tracking IDs is documented.

If an application generates a different value for the same user at every join, it fails the first check. If nobody has written down how the IDs are structured, it fails the third.